`claude_code_team_memory_mode` is an update type in the Claude Compliance API that records a change to an organization's Claude Code team memory mode setting. It occurs in the `updates` array of a `ClaudeOrganizationSettingsUpdated` activity from `GET /v1/compliance/activities`. Its values are strings rather than booleans: `current_value` and `previous_value` are each `"all_org_members"`, `"github_repo"`, `"off"`, `"specific_groups"` or `"unspecified"`, or null.

```json
{
  "type": "claude_code_team_memory_mode",
  "current_value": "specific_groups",
  "previous_value": "off"
}
```